**The Crawl-delay extension for Anthropic bots**

Crawl-delay is a non-standard extension to robots.txt, the file in which a site gives directives to crawlers. Anthropic supports it as a way for site owners to limit the crawling activity of its bots. A rule names the bot on a `User-agent` line and gives the delay value on the next line. For ClaudeBot, Anthropic's robot for potential training content, an example is:

```
User-agent: ClaudeBot
Crawl-delay: 1
```